**Q: My worry with the Amazon Selling Partner plugin for Claude is that I'll get boilerplate tips and then have to jump back into Seller Central to sign off on anything. Is that how it works?**

Not according to its marketplace listing, which addresses both points. The listing says you can ask Claude about sales, inventory and listing performance and "get recommendations grounded in your own data, not generic advice." The plugin connects your Amazon Seller Central account to Claude, so the data in question is yours. As for sign-off, the listing says that you review and approve every action "without switching back to Seller Central." The plugin is currently in beta.